**Claude Mythos 5.2 is marked Active, so any Claude API account can use it, right?**

No. Claude Mythos 5.2, Claude Mythos 5.1 and Claude Mythos 5 are Active, but for verified organizations only. For Claude Mythos 5.2, that means organizations verified through Anthropic's verification programs, such as the Cyber Verification Program. Among the current recommended models, the Mythos family alone carries this restriction: the Claude Fable, Claude Opus, Claude Sonnet and Claude Haiku models are simply Active. If your organization isn't verified, look at Claude Fable 5.2 (`claude-fable-5-2`). It is the same model as Claude Mythos 5.2, with the same capabilities, limits and per-token pricing, and it is open to all customers.